**Q: I've used the Legal Builder Hub for a while. My understanding is that the practice profile gets read once at setup, so editing it later won't affect what's recommended. True?**

That's mistaken. The Legal Builder Hub plugin in Anthropic's claude-for-legal repository keeps your practice profile at `~/.claude/plugins/config/claude-for-legal/legal-builder-hub/CLAUDE.md`, and it re-reads that file every time you run either of these commands:

```
/legal-builder-hub:registry-browser
/legal-builder-hub:related-skills-surfacer
```

The first searches watched registries for community skills, and the second suggests skills based on what you've been doing. Because both runs trigger a fresh read, adjusting your practice type, your industry, or your watched registries sharpens the recommendations that you get afterward.